**`CACHE_FILE` and `cacheIsStale` in a Node.js Claude Code status line script**

`CACHE_FILE` in a Node.js script for Claude Code's status line points to a file in `os.tmpdir()` whose name ends in the session ID, taken from `data`, the parsed JSON input from stdin. `cacheIsStale` reports true when the file doesn't exist or its age in seconds is above `CACHE_MAX_AGE`. Both `Date.now()` and `mtimeMs` are divided by 1000 for the comparison.

```javascript
const sessionId = data.session_id;

const CACHE_FILE = path.join(os.tmpdir(), `statusline-git-cache-${sessionId}`);
const CACHE_MAX_AGE = 5; // seconds

const cacheIsStale = () => {
    if (!fs.existsSync(CACHE_FILE)) return true;
    return (Date.now() / 1000) - fs.statSync(CACHE_FILE).mtimeMs / 1000 > CACHE_MAX_AGE;
};
```